`credential_host_restricted` calls for a search across every Claude Tag Bundle in the organization. The Claude Tag API (beta, Claude Enterprise only) returns it when you add a credential for a host that any of your Bundles blocks on port 443, so the responsible block entry may sit in a different Bundle from the one you're editing. A block entry is a domain rule refusing Claude's requests to a host. Existing credentials are handled differently: they follow the order of precedence, which ranks a channel's Bundles ahead of its workspace's.